Upstream OCSF export is an open point in the architecture document of Anthropic's openshell-policy quickstart. On OpenShell 0.1.2's docker driver, the supervisor cannot create `/var/log/openshell-ocsf.*.log` on its read-only root, so the audit collector reads the gateway's stream instead. The document says that once OpenShell writes OCSF JSON somewhere the supervisor can write, or exports it, that output should be preferred to parsing shorthand.